**The five stages of a basic RAG flow**

Retrieval-augmented generation (RAG) finds the parts of a document that are relevant to a question, so that they can be used in generating a response. The Claude Academy course "Claude with Google Cloud's Vertex AI" builds a basic version in Python, in five steps:

1. Chunk the source text by section.
2. Generate an embedding for each chunk.
3. Store the embeddings in a vector database.
4. Generate an embedding for the user's query.
5. Search the vector database for the most relevant chunks.

The flow depends on embeddings. An embedding is a numerical representation of a piece of text that captures its semantic meaning. Once text has this form, different pieces of it can be compared mathematically. The course produces one embedding per chunk with a single line:

```python
embeddings = generate_embedding(chunks)
```

A vector database holds these embeddings and answers similarity searches. Given the embedding vector of a user's question, it finds the stored vectors that lie closest to that vector in the high-dimensional embedding space. In a simplified two-number illustration, the query vector "0.1, 0.89" goes to the database, which returns "0.295, 0.955" as the closest vector.

For its vector database, the course uses a custom class named `VectorIndex`. The class has three responsibilities: storing vectors, calculating distances with cosine similarity, and retrieving documents.

These five steps cover the core RAG workflow. Real-world applications can present scenarios where this basic approach does not work as expected, and such cases call for refinements beyond it.